Crossword hints only need a sentence, so a puzzle publisher capped its Claude Opus 4.8 replies at a small size and never asked for reasoning. In trials on Claude Fable 5.2, some hints stop short and output costs look higher.

Claude Fable 5.2 always runs with adaptive thinking, even when the request omits `thinking`. Those thinking tokens are billed as output tokens, and `max_tokens` covers thinking plus response text. A cap sized for one sentence now has to hold the reasoning too, so the publisher should revisit `max_tokens`.

The control for thinking depth is `effort`, which has five levels and defaults to `high` on Claude Fable 5.2. Lowering it yields less thinking. To pick the level, run a fresh effort sweep, meaning the publisher's own evals at different levels, rather than carrying over a value tuned for Claude Opus 4.8.